**`screenshot`, `zoom`, `find`, `get_page_text`, `read_console` and `read_network`: six observing members with small inputs**

These six members of the Claude API's browser use tool (`browser_toolset_20260801`) look at a page and need very little input. `screenshot`, `get_page_text`, `read_console` and `read_network` accept nothing but an optional `tab_id`, which falls back to the active tab. `find` adds one value, a natural-language `query`, and `zoom` adds one value, a `region` of the viewport. Four of the six are offered to Claude by default. `read_console` and `read_network` start disabled and appear only after you enable them.